**Safeguards for early tool starts in a streamed Claude response**

*Question:* I'm kicking off read-only tools on `content_block_stop`. What guards do I need?

**Answer:** You need one guard before the tool starts and one after the response ends. On the Claude API, `content_block_stop` is the streaming event that marks the end of each tool call, and it arrives before you know how the whole response finishes.

1. Before starting, validate the parsed input against the tool's schema.
2. When the stream completes, read the stop reason. If it is `tool_use`, keep the result. With any other stop reason, throw the result away.

Keep this pattern to independent, read-only tools, because starting early skips the usual check of the stop reason before a tool runs.